Long tutoring sessions in a chess coaching app have its developer interested in a Claude API capability still labeled beta. The existing Rust code sends ordinary requests with `client.messages().create(params)`, and it isn't obvious how to opt in.

The Anthropic Rust SDK, itself in beta, handles this with three changes. The request is built from the types in `anthropic::types::beta`, so `BetaMessageParam` replaces the usual message type. The beta is named on the params builder with `add_beta()`. The call then goes through `client.beta()`.

```rust
let question = BetaMessageParam::user("Explain the Sicilian Defense");
let params = MessageCreateParams::builder()
    .model(Model::ClaudeOpus5_6)
    .max_tokens(1024)
    .messages([question])
    .add_beta(AnthropicBeta::ContextManagement2025_06_27)
    .build();
let message = client.beta().messages().create(params).await?;
```

`AnthropicBeta::ContextManagement2025_06_27` is one example of a beta name; the app passes whichever beta it wants to use.